**Q: My agent runs on the Claude Messages API at high effort, but some turns after a tool result come back with no thinking block at all. I assumed high effort meant thinking on every turn. Is something broken?**

Nothing is broken, and that assumption is the part to drop. In a tool-use loop, where your code runs a tool and sends the result back to Claude, a follow-up request that does no more than process tool results can skip thinking at any effort level. High levels are included.

A higher `output_config.effort` value makes Claude think more readily and at greater length on models that support the parameter. It doesn't promise a thinking block on each request, so write your loop to handle responses that have none.